A developer at a translation agency processes whole product manuals with the Claude Message Batches API. To spot cut-off translations, she wrote a script that checks whether the final sentence ends in a period, and it misfires often.

With Resumable Messages enabled (beta, header `resumption-2026-10-08`), the result itself tells her. Once the batch ends, she inspects the message of every `succeeded` result and looks for `resumption` inside `stop_details`. When that field exists and its `type` is `available`, the request paused, and `token` contains the resumption token needed to continue the turn. A `succeeded` status therefore doesn't prove that the translation is finished.

Field names vary by SDK language. Java and PHP use `stopDetails`, while C# and Go use `StopDetails`, `Resumption` and `Token`.